Authentication is absent from the Simple Chat App, the React and Express demo for the Claude Agent SDK in anthropics/claude-agent-sdk-demos. The app has neither user authentication nor authorization, which means that anyone can access any chat. Because it is an example for demonstration purposes, a production version should add both user authentication and authorization.